A real-estate listing tool must cut off one specific billing link for a customer while leaving alone a newer one that the customer may have made. The developer has to pick between two back-end routes in Linked billing (Claude Platform OAuth, beta).

| Detail | Revocation request | Unlink endpoint |
| --- | --- | --- |
| Host | `auth.claude.com` | `api.anthropic.com` |
| Authenticates with | Your app's client authentication | Your operator service account |
| Beta header | None | `user-profiles-search-2026-08-30` |
| Ends | One connection, or all of your app's connections on a profile | All of your app's connections on a profile |

A connection ties the customer's Claude organization to their user profile. Only the revocation request can end a single one, by sending `connection_id`, so it fits here. The unlink endpoint always ends every connection of your app on the profile.